Marcus, a marketing director, has been copying chat messages into a text file and downloading shared documents one at a time so an assistant can see them. The campaign review he needs to present draws on a busy team channel and a shared folder.

With Claude Cowork's deck-building workflow he can stop exporting. Slack and Google Drive are connected through connectors, which give Claude access to those tools. After connecting them, Marcus points Claude at somewhere to begin. A Slack channel, a Drive folder or an email thread can each serve as that starting point. He picks the campaign's Slack channel, and Claude works outward from it, following the people and documents it finds there. He also gives Claude access to his local files in Claude Desktop, which the workflow requires.